**Design note: why finding and triage are separate calls**

*Scope.* This note covers two stages of the Claude Cookbook vulnerability detection agent, a Python pipeline built on the Claude Agent SDK with model `claude-opus-4-7`. The find stage searches C source for memory-safety bugs. The triage stage filters what the find stage reports.

*The find stage favors recall.* It is tuned to miss as little as possible, and that has a known cost. Its output usually holds duplicates, meaning one root cause reached from two paths, and now and then a finding that does not hold up. The pipeline accepts this noise and assigns the cleanup to a separate step.

*Triage starts fresh.* It is a new `query()` call that re-reads the code and performs three tasks:

- It checks each finding against the actual lines and cites the line.
- It merges duplicates that share a root cause.
- It derives severity from reachability across the trust boundaries in the threat model. A trust boundary is a point where untrusted input crosses into the program, such as an attacker-authored file reaching a parser.

*Severity is not passed along.* Triage deliberately ignores the find agent's severity scores. Working severity out a second time, independently, is a cheap way to catch overconfidence.

*The threat model serves both stages.* It is produced earlier in the pipeline and embedded in each prompt, for different purposes. In the find prompt it directs attention to entry points and threats already identified, so the agent does not spend effort deriving them again. In the triage prompt it supplies the trust boundaries against which severity is judged.